**Opening a Python MCP server for browser testing**

Two steps bring a Python Model Context Protocol (MCP) server into a browser-based debugging tool. The first is activating the project's Python environment, using the command given in the project's README. The second is passing the server file, `mcp_server.py` in this example, to the following command:

```bash
mcp dev mcp_server.py
```

What this starts is the MCP Inspector, which ships as part of the Python MCP SDK.